# Design note: the problem behind each section of AI Fluency for Scientists

The Claude Academy course AI Fluency for Scientists (beta) has six sections, and each responds to a particular problem. Three of them line up with the three things that learners build.

*Lay the groundwork* comes first because two decisions belong before any work is handed to an AI: how you will collaborate with it, and what data you are comfortable sharing.

*Give AI the context and goals it needs* addresses the tendency of AIs to answer generically when they lack context about your work. One of the course's three builds meets this need: a workspace in which Claude already knows your research.

*Build good habits for working with AI* starts from the observation that how you work with an AI affects the result as much as what you ask for.

*Learn to work agentically* deals with a limit of chat, where you direct every step and save time only while you are present. The matching build is an agent that finds new papers in your field and reports weekly.

*Find the edge of Claude's evolving capabilities* responds to the rapid advance of AI, asking learners to stay adaptive, keep an experimental mindset and think bigger about what is possible.

*Set benchmarks for the progress that matters to you* closes the course. New models come out often, and their public scores say little about your own work. The third build, a five-task benchmark of your own, lets you tell in minutes whether a new model is better at your tasks.